A release manager finds that her developers now write far more code than the build and review steps can comfortably absorb, and she wants to know where another company put its money. Asked by Anthropic's Boris Cherny in Office Hours how DoorDash uses Claude Code today, co-founder and CTO Andy Fang said use is "pretty much widespread" across the organization. People either use Claude Code or use Claude models within other harnesses, meaning other tools that run the models. To tap the increased throughput and make it as frictionless as possible, Fang said DoorDash was investing a lot more in automation. He named two areas: CI/CD, the continuous integration and delivery process that code passes through, and AI code review agents that DoorDash builds using Claude.